# Choosing a permission mode in Claude Code

Every Claude Code session has a permission mode, which decides which actions Claude may take without asking you first. Interactive terminal and VS Code sessions begin in auto mode, the built-in starting mode, unless settings change it. The choice among modes comes down to who reviews each action.

**Choose auto mode when you want a model to do most of the reviewing.** A separate classifier model examines actions in your place and blocks those it judges unsafe. Some actions are approved outright, some go to the classifier, and Claude Code still asks you about certain others. Ask and deny rules that you wrote explicitly keep applying. Your organization can turn auto mode off, so it may be unavailable to you.

**Choose Manual mode when you want to review changes yourself.** Claude Code starts with read-only permissions. Before it edits a file, runs tests or executes a command, it asks, and you either approve that one action or allow it from then on. A built-in set of read-only commands, among them `ls`, `cat` and `git status`, runs with no prompt.

**Choose Accept Edits mode when file changes inside the project need no individual approval.** File edits are approved automatically, along with a fixed set of filesystem Bash commands like `mkdir`, `touch`, `rm`, `mv`, `cp` and `sed`, for paths in the working directory. That set includes `rm`, so deletions in the working directory go through without a prompt. On your computer, out-of-scope paths and other Bash commands that aren't read-only still prompt.

| Mode | How actions are cleared |
|---|---|
| Auto | Classifier model, plus your ask and deny rules |
| Manual | You, apart from built-in read-only commands |
| Accept Edits | Automatic for working-directory edits and fixed filesystem commands |